**When a generic placeholder is not enough**

An agent on the Claude API might need a huge ledger result reduced to one line noting how many rows were reviewed, while short tool results stay intact and pruning happens only where it spares the prompt cache prefix. Server-side context editing cannot do that, since it substitutes a generic placeholder for the entire result, and server-side compaction offers less control too. The approach that fits is a client-side rolling buffer. Check the model first: if it runs a preserved thinking check, editing history this way risks rejection of the following request.